**`config.packages` in a Claude Managed Agents environment**

`config.packages` is the environment setting in Claude Managed Agents that pre-installs software and caches it across sessions. It supports six package managers, which run in alphabetical order: `apt`, `cargo`, `gem`, `go`, `npm` and `pip`. Versions can be pinned, for example:

```
pandas==2.2.0
express@4.18.0
```

One condition applies when the environment's networking mode is `limited`. In that case `packages` requires `allow_package_managers: true`, and a request without it is rejected with a 400.